# Code review: error handling in a Workspace provisioning script

This bash script calls the Claude API's Create Workspace endpoint and reports failures by HTTP status.

```bash
status=$(curl -s -o out.json -w '%{http_code}' \
    https://api.anthropic.com/v1/organizations/workspaces \
    -H 'Content-Type: application/json' \
    -H 'anthropic-version: 2026-10-21' \
    -H "Authorization: Bearer $ANTHROPIC_API_KEY" \
    -d '{"name": "Workspace Name"}')
[ "$status" = 400 ] && echo "bad request"
```

**Comment 1: the status hides the cause.** Most of this endpoint's codes use 400, so "bad request" tells the operator very little. Among the failures it lumps together are `access_transparency_required`, `baa_confirmation_required`, `external_key_validation_failed`, `external_key_validation_timed_out`, `grant_required`, `key_profile_mismatch`, `organization_not_eligible`, `storage_profile_mismatch`, `user_profile_not_found` and `workspace_policy_violation`. The specific code sits in the response body at `error.details.error_code`, so print that.

**Comment 2: four codes never reach this branch.** `sandbox_egress_restricted` comes with 403 and `external_key_changed` with 409. Both `authorization_check_unavailable` and `workspace_created_incomplete` come with 503. A check for 400 alone passes over all four in silence, and a check for 503 alone couldn't separate the last two.

**Comment 3: leave room for general errors.** Any Claude API method can also return the general HTTP errors, so the script should report every non-200 response, including one whose code it doesn't recognize.

Suggested replacement for the last line:

```bash
if [ "$status" != 200 ]; then
    code=$(jq -r '.error.details.error_code // "none"' out.json)
    echo "Create Workspace failed: HTTP $status, code $code"
    cat out.json
    exit 1
fi
```

Printing the whole body also preserves the error's `message`, which several codes use to explain the failure.